# Glossary: terms in a Claude Enterprise MCP tunnel setup

**Owner.** In MCP tunnel setup, this means an Owner or Primary Owner of the organization. This person does every step that happens in claude.ai, while an engineer deploys the tunnel stack.

**Tunnel.** The object an Owner makes with **Create tunnel** under **Organization settings > Tunnels** (https://claude.ai/admin-settings/tunnels). Its name is fixed once entered.

**Tunnel ID.** An identifier beginning with `tnl_`. The Owner copies it from claude.ai and gives it to the engineer.

**Domain.** The tunnel's address, in the style of `abc123.tunnel.anthropic.com`. It goes to the engineer along with the ID.

**Connect token.** A secret created on the tunnel's page and displayed a single time. Any tunnel client that connects with it can receive any request for the tunnel.

**Setup token.** A second kind of secret, also displayed a single time. Whoever holds it can add or revoke a certificate authority (CA) on the tunnel. Neither token can be created while API key creation is off, and both reach the engineer through the organization's secrets manager.

**`mcp-proxy`.** The stack's proxy. It needs a server certificate from a CA that the tunnel trusts.

**Setup component.** The part of the stack that can create both the CA and the `mcp-proxy` certificate, then add the CA with a setup token. Choose this route only if neither your own server certificate nor your own CA fits. It leaves the CA key in the deployment.

**Tunnel certificate API.** The beta API through which the setup component adds the CA.

**Research preview tunnel.** An existing claude.ai tunnel whose page has a **Beta** badge, a **Beta token**, or no **Connect tokens** section. If you have one, read "Upgrading from research preview" before starting a Docker Compose setup.